The `stop_reason` values in a Claude API response each name a cause for the model ending its generation:

| Value | Cause |
|---|---|
| `end_turn` | Natural finish |
| `max_tokens` | The `max_tokens` limit was hit |
| `stop_sequence` | A custom stop sequence was hit |
| `tool_use` | Claude wants to call a tool |
| `pause_turn` | Paused, and can be resumed |
| `refusal` | Refused for safety reasons |
| `schema_enforcement_failed` | Output never matched the schema |

In the Python SDK the field is read as `response.stop_reason`.